A graduate student in economics was building a spreadsheet on how betting odds shift around news events. She needed clean numbers rather than screenshots: what each outcome cost, how much trading happened recently, and how prices had moved over time.

Lukka Prediction Markets Data MCP, a connector for Claude, returns that kind of structured data. She can ask for markets on a topic, for one specific event, or for a price history. The response can include events together with their outcomes, current and latest pricing with bid/ask, and open interest. It also reports traded volume and trade counts over two windows, 1 hour and 24 hours. For the time series in her spreadsheet, the connector supplies OHLC (open, high, low, close) price history, and it does so per outcome, so each possible result of an event has its own record.